**Local environment (Claude Desktop, Code tab)**

Local is one of the environments available when you start a Claude Code session in the Code tab of Claude Desktop. An environment is the setting that determines where Claude executes. With Local, Claude runs on your own machine and has direct access to your files. The alternatives in the same selector are Cloud, SSH and, on Windows, WSL.